**I scheduled a Claude Code session task as `7,37 * * * *` because I figured odd minutes avoid the delay. It keeps firing at :13 and :43, even with nothing else going on. Is the session lagging?**

No, that's jitter, the delay Claude Code adds to recurring session-scoped scheduled tasks. Your runs are 30 minutes apart, so the delay falls between 0 and 15 minutes, and yours is 6.

A task with equal gaps, such as hourly, daily or every 10 minutes, is late by the same number of minutes on every run, idle session included. With uneven gaps, such as `:00` and `:15` each hour, the delay can differ at each. Picking another minute shifts the run time, but a delay still gets added to it.